**I assumed Claude apps gateway rejects unencrypted connections by itself. Is there any TLS work left for me in production?**

Yes, because the gateway doesn't refuse plain HTTP. In production, serve the gateway's `public_url` over HTTPS in one of two ways. Either terminate TLS on the gateway's own listener with `listen.tls`, or put a TLS-terminating ingress in front of replicas that speak plain HTTP. Set `listen.public_url` in both cases. Two more items belong on the checklist. Your identity provider (IdP), the OIDC service that developers authenticate with, must serve HTTPS in production. Set the `Strict-Transport-Security` header at your ingress as well.